**Onboarding memo: why our two Claude projects use different products**

Welcome to the team. You will notice that the support assistant and the overnight research job are built differently, and this memo explains the split.

The support assistant runs on the Messages API, which gives direct access for prompting the model. We wrote our own agent loop for it and wanted to decide each step ourselves. Custom loops and fine-grained control are the cases for which the Messages API is the better fit.

The research job uses Claude Managed Agents. That product is an agent harness that comes pre-built, can be configured, and runs in managed infrastructure. It suits tasks that run for a long time and work that completes asynchronously, which describes a job that we start in the evening and read the next morning.

Two facts about the Messages API come up often in planning meetings.

First, its status is stable, and that holds on seven platforms:

1. Claude API
2. Claude Platform on AWS
3. Amazon Bedrock
4. Amazon Bedrock (bedrock-runtime)
5. Claude Models on Google Cloud (Anthropic managed)
6. Claude Models on Google Cloud (Google managed)
7. Microsoft Foundry

Second, its standard calls for generating Claude responses are eligible for zero data retention (ZDR). The eligibility has a condition attached: restrictions apply to Covered Models, so repeat that caveat whenever you quote the ZDR point.